An on-call engineer at a hospital supplier sees her team's gateway return 503 on Monday's first request after a quiet weekend. Nobody changed anything.

Her team adapted the Claude Tag Custom Gateway sample (anthropics/claude-tag-wif-gateway-sample on GitHub), which verifies identity tokens with signing keys fetched from the token's issuer. It trusts those keys for at most one hour after the last successful fetch. This key age limit is `MAX_KEY_AGE_SECONDS` in `gateway/constants.py`. Past the limit, the gateway answers 503 for that issuer's tokens until a fetch succeeds, so that an issuer outage cannot keep a withdrawn key accepted indefinitely.

The gateway fetches only when a request arrives. After sitting idle for longer than the limit, it refetches on its next request and answers 503 if that fetch fails, which fits what she saw.